**Keep-the-last-few-turns trimming: is there a supported API version of it?**

*Our harness summarizes old turns itself and keeps the recent tail. I was told that on Claude models with preserved thinking this pattern has no safe form.*

That was the case without a newer beta. On-demand compaction (beta `compact-2026-09-04`) gives both keep-tail and background compaction an append-only form, in which the thinking blocks in the kept turns stay valid. You ask for it by adding this field to a request:

```json
"compaction": {"type": "summarize"}
```

The form exists on the Claude API, Claude Platform on AWS, Google Cloud Vertex AI, Microsoft Foundry and Claude in Amazon Bedrock (`bedrock-mantle`). Supported models differ by platform: Claude Fable 5.2, Claude Mythos 5.2 and Claude Mythos 5.1 on Amazon Bedrock, for example, don't have it.